# Main agents and sub-agents in the Claude Agent SDK

An application built with the Claude Agent SDK for Python can contain two kinds of agent. The main agent is the one you talk to. Sub-agents are its workers.

You write the definition for both kinds, but you invoke only one of them. The main agent is configured through `ClaudeAgentOptions`, you start it with `client.query()`, and its output streams back to you. A sub-agent is described with an `AgentDefinition`, and the caller is the main agent, which uses the `Task` tool and receives a single message in return.

| | Main agent | Sub-agent |
|---|---|---|
| Defined with | `ClaudeAgentOptions` | `AgentDefinition` |
| Invoked by | You, through `client.query()` | The main agent, through `Task(...)` |
| Conversation history | All of it | None, only the `Task` prompt |
| Output | Streams to you | One message to the main agent |

Four fields describe a sub-agent. `description` says when the orchestrating main agent should use it. `prompt` is its system prompt. `tools` is the allowlist of tools that it may call. `model` is optional and overrides the model, for example with `"haiku"` when a cheap and fast worker suits the job.

The history row deserves attention. Whatever the user said earlier in the conversation is visible to the main agent and invisible to the sub-agent, which starts from the prompt handed to `Task`.

That isolation is a form of context engineering, meaning deliberate control over what occupies a model's context window. Suppose a research sub-agent makes twelve tool calls and follows three dead ends. All of that back-and-forth stays in the sub-agent's own context window. The main agent's window receives the findings alone and stays clean.